**Q: Am I right that the CoCounsel Legal connector for Claude starts out with only Westlaw Deep Research, with other CoCounsel Legal features planned for later?**

Yes. The plugin's README, in Anthropic's claude-for-legal GitHub repository, puts it this way: "The connector launches with Westlaw Deep Research and will expand to additional CoCounsel Legal capabilities over time." At launch, then, a CoCounsel Legal subscriber gets Westlaw Deep Research inside Claude: jurisdiction-specific research across U.S. federal and state law, delivered as fully cited reports with Westlaw and Practical Law links. The expansion is a stated plan for the future. The README does not name the additional capabilities or say when they will arrive.